# Three questions that settle your Bedrock endpoint type for Claude

Amazon Bedrock's `bedrock-runtime` endpoint serves Claude through global endpoints and regional endpoints, the latter also known as CRIS. Work through these questions in order.

**1. Is the application bound by data residency or compliance requirements?** If so, a regional endpoint is required, since it guarantees that data travels through specific geographic regions. On Claude 4.5 and later models outside AWS GovCloud, budget for a 10 percent premium over global pricing.

**2. Is residency flexible?** Then take the global endpoint, the option Anthropic recommends. It has no pricing premium, and its dynamic routing to regions with available capacity delivers maximum availability and uptime.

**3. Does the model offer that endpoint type?** Availability differs by model, so check before committing. The choice is expressed as a prefix on the base model ID. `global.` means global cross-region inference, as in `global.anthropic.claude-opus-4-6-v1`. The remaining prefixes are regional and named for their geography: `au` stands for Australia and `jp` for Japan. A regional request goes to an AWS region that its prefix covers, such as `ap-southeast-2` for `au.`.

**Testing a global choice.** In a direct InvokeModel call, the prefixed ID sits in the URL path between `/model/` and `/invoke`, and the body supplies `anthropic_version`. This request reaches Claude Opus 5.6, signed with SigV4 and authenticated with an access key, secret key and session token:

```bash
curl https://bedrock-runtime.us-west-2.amazonaws.com/model/global.anthropic.claude-opus-5-6/invoke \
  --aws-sigv4 "aws:amz:us-west-2:bedrock" \
  -u "$AWS_ACCESS_KEY_ID:$AWS_SECRET_ACCESS_KEY" \
  -H "x-amz-security-token: $AWS_SESSION_TOKEN" \
  -H "content-type: application/json" \
  -d '{"anthropic_version": "bedrock-2023-05-31", "max_tokens": 1024, "messages": [{"role": "user", "content": "Hello, world"}]}'
```